**Q: I'm assuming a Zoom Phone recording and its transcript come from one download URL with one ID. Correct?**

No. The Zoom Phone API, as inventoried in the partner-built Zoom plugin for Claude, has two separate download endpoints, and their path parameters have different names:

```
GET /phone/recording/download/{fileId}                   phoneDownloadRecordingFile
GET /phone/recording_transcript/download/{recordingId}   phoneDownloadRecordingTranscript
```

The recording itself is downloaded with `phoneDownloadRecordingFile`, which takes a `fileId`. Its transcript is downloaded with `phoneDownloadRecordingTranscript`, which takes a `recordingId`. Note the path segments as well: the recording download uses the singular `recording`, and the transcript download uses `recording_transcript`. Both operations belong to the Recordings tag.